**Post-incident review: the AWS account that stayed linked**

**Summary.** A logistics company had linked an AWS account to one of its Anthropic organizations in Anthropic's Verification Portal, then realized that the account belonged under a different organization. An engineer tried to correct this by removing Anthropic's verification access. The account didn't move, and the team could no longer refresh it.

**What happened**

1. During linking, the AWS admin had created the `AnthropicVerification` role, which gives Anthropic verification access and can only read its own definition.
2. The engineer opened the account's page in the portal, found **How to revoke**, and followed it. Those instructions cover removing the access granted during setup.
3. He expected the link to disappear so that he could create it again elsewhere. The account remained linked to the original organization.
4. A colleague later tried to refresh the linked account and couldn't.

**Cause.** Revoking and unlinking were treated as one action. Revoking is self-service and allowed at any time, and it leaves the link intact. Unlinking is done through the Anthropic account team or Anthropic support. The blocked refresh was a direct effect of step 2: an AWS account or Google Cloud project can't be refreshed while the access is removed.

**Fixes**

- The AWS admin granted the verification access again, which has to come before any refresh.
- The team asked its account team to move the account to the intended organization. Anthropic support is the other contact for a move, and the same two contacts handle unlinking.

**Prevention.** The person linking now checks the organization name at the bottom of the portal's sidebar before starting.